**Decision guide: which Zoom Video SDK Windows sample fits the job**

Zoom's official Windows samples are at https://github.com/zoom/videosdk-windows-rawdata-sample. The partner-built Zoom plugin in Anthropic's knowledge-work-plugins repository includes a reference guide to them in its Video SDK Windows skill, and the choices below follow that guide.

**If the app must read media out of a session,** pick by input. Remote video becomes YUV420 frames in VSDK_getRawVideo, session audio becomes PCM samples in VSDK_getRawAudio, and a screen share becomes YUV420 frames in VSDK_getRawShare.

**If it must supply its own media,** pick by output. VSDK_sendRawVideo turns YUV420 frames into a virtual camera, VSDK_sendRawAudio turns PCM samples into a virtual mic, and VSDK_sendRawShare turns YUV420 frames into a screen share.

**If it must exchange commands or reach phones,** use VSDK_CommandChannel for custom commands at 60 messages per second, VSDK_CallIn for dial-in over the PSTN (the telephone network), or VSDK_Callout for PSTN dial-out.

**If cameras or shares are the concern,** there are five options. Testing devices before joining points to VSDK_PreviewCameraAndMicrophone. Multiple video streams point to VSDK_MultiStreamVideo. A secondary camera shared as multi-camera points to VSDK_Share2ndCameraAsMultiCam, and camera content sent as a share points to VSDK_Share2ndCameraAsShareScreenDemo. Custom share processing is shown in VSDK_ShareScreenPreprocessorDemo.

**If the need is something else,** look at VSDK_CloudRecording to start and stop cloud recording, VSDK_ServiceQuality to monitor quality through network statistics, VSDK_TranscriptionAndTranslation for real-time captions, VSDK_RTMSDemo for RTMS integration, or VSDK_DuilibDemo2 for a complete GUI application.